`prefix_mismatch_behavior` and `input_transformations` work as a pair in the Claude API's preserved thinking feature. The prefix check fails when `system`, `tools` or an earlier message changed ahead of a thinking block, which is Claude's reasoning from a previous turn. For such a request, `prefix_mismatch_behavior` picks either a 400 error or having the API drop the failing blocks, and dropping has a cost. In the response, `input_transformations` lists the thinking blocks that were dropped or let through.